**Q: In Zoom's `onMeetingStatusChanged`, the second argument is always an error code, right? I've been logging it as an error everywhere.**

Not in every case. The example in the Zoom plugin's Windows Meeting SDK guide labels `iResult` in `onMeetingStatusChanged(MeetingStatus status, int iResult)` according to the status. When the status is `MEETING_STATUS_ENDED`, it logs `iResult` as the reason. When the status is `MEETING_STATUS_FAILED`, it logs `iResult` as the error. The example's other cases don't print `iResult` at all. These are the two log lines:

```cpp
// MEETING_STATUS_ENDED
std::cout << "[MEETING] Status: ENDED (Reason: " << iResult << ")" << std::endl;

// MEETING_STATUS_FAILED
std::cout << "[MEETING] Status: FAILED (Error: " << iResult << ")" << std::endl;
```